The variant table opens the results on a hillclimb page built beyond `report.html`, where a variant is one version of the Claude app tried against the eval. It has one row per variant and marks the best one. A row holds the one-line change, the held-out (test-split) score with its interval, the train score, and the guardrail and cost columns carried over from the hillclimb status table.